**Why does `/code-review` report fewer small issues?**

*Question:* `/code-review` used to give me a long list of nitpicks. Lately, on Opus 5.5 in the terminal, the minor stuff is gone. Did I break a setting?

*Answer:* You didn't. Claude Code 2.1.348, released December 15, 2026, changed `/code-review` in the terminal and in the cloud. On Opus 5.5 and Fable, when effort is below max, the review was changed to look for missed bugs and to hide minor findings. To see the hidden findings, add `--include-nits` or `--include-pre-existing`:

```
/code-review --include-nits
/code-review --include-pre-existing
```

The change was announced for those two models below max effort, and for terminal and cloud sessions.